The "black screen after join" problem in the Zoom Meeting SDK for web occurs when a meeting joins but only the app shell or a blank or black area shows. The Zoom plugin's troubleshooting guide says the Zoom UI may be rendered yet covered by the SPA (single-page application) layout, modals or fixed headers. It applies mostly to Client View, and occasionally to Component View when the container is mis-sized or overlaid. The Client View fix is:

```css
#zmmtg-root {
  position: fixed !important;
  top: 0 !important;
  left: 0 !important;
  right: 0 !important;
  bottom: 0 !important;
  width: 100vw !important;
  height: 100vh !important;
  z-index: 9999 !important;
}
```